**`ExternalKeys.Validate` (Anthropic Go SDK, beta)**

`client.Beta.Organization.ExternalKeys.Validate` validates one of an organization's external keys. This beta method of the Anthropic Go SDK sends POST /v1/organizations/external_keys/{external_key_id}/validate. Its arguments are just a `context.Context` and the `externalKeyID` string, with no params struct, even though the request is a POST. The result type is `*anthropic.BetaOrganizationExternalKeyValidateResponse`, returned along with an `error`.

```go
client.Beta.Organization.ExternalKeys.Validate(ctx context.Context, externalKeyID string) (*anthropic.BetaOrganizationExternalKeyValidateResponse, error)
```